**Our managed settings have deny rules, blocked models, a few hooks and a status line, and two teams need different rules. How does that map to the Enterprise Admin Console?**

Copy the restrictions into the JSON on the console's **Claude Code** page. Examples are `permissions.deny`, `permissions.ask`, `deniedModels`, `deniedMcpServers`, and `sandbox.filesystem.denyRead`. Hooks and `statusLine` go in that JSON too. Because the JSON applies to every developer, settings that differ by team belong in a group's policy instead.

Be careful with hooks and the status line. Both run commands on the developer's computer without Claude Code asking first, and values that you already saved apply as soon as a developer has Claude Code 2.1.336 or later.